# Design note: settle the Claude apps gateway's address first

A Claude apps gateway is a service that developers sign in to from Claude Code through their organization's identity provider (IdP). Running one takes three kinds of work: registering an OAuth client in the IdP, deploying the gateway as a container on a platform such as Kubernetes or Cloud Run, and operating it day to day. Its options live in `gateway.yaml`, which it reads at boot. One decision comes before the choice of hosting: the gateway's address.

## The constraint

During sign-in, Claude Code rejects any gateway whose hostname resolves to a public IP address. The rejection applies even when that address can't be reached from the internet.

## Why the constraint exists

A gateway can push settings onto users' machines, and those settings can include hooks that run shell commands. The address check lowers the chance that someone signs in by accident to a malicious gateway on the public internet. An organization's own gateway belongs off the internet as well.

## Options

1. **A private address.** This is the usual choice. Users reach the gateway on the internal network or through a VPN.
2. **A listed public range.** Where the internal network is numbered from public IPv4 ranges, you can list one range containing both the gateway and the users' machines. Claude Code treats that match as evidence that the gateway is internal.
3. **Neither fits.** Raise it with your Anthropic account team.

## Effect on the IdP registration

The address also appears in the IdP setup. The gateway is registered as a confidential OAuth/OpenID Connect (OIDC) web application with exactly one redirect URI, which contains the gateway's host:

```text
https://<gateway>/oauth/callback
```

That application is then assigned to the users or groups who should have gateway access.